**Q: Walk me through what happens between Claude asking for a capability and my app picking which tools to hand back.**

With embedding-based search as built in the Claude Cookbook recipe "Tool search with embeddings", your client-side Python code performs three steps:

1. **Embed the query.** Claude's natural-language request is converted into the same vector space as the tools.
2. **Calculate similarity.** Cosine similarity is computed between the query vector and each tool vector.
3. **Rank and return.** Tools are sorted by similarity score and the top N matches are returned.

```python
query_embedding = embedding_model.encode(query, convert_to_numpy=True)
similarities = np.dot(tool_embeddings, query_embedding)
top_indices = np.argsort(similarities)[-top_k:][::-1]
```

`embedding_model` is all-MiniLM-L6-v2, `tool_embeddings` holds the precomputed tool vectors, and `top_k` is N. The dot product equals cosine similarity here because this model returns normalized embeddings.